**How do I fetch only new Compliance API activities since my last run?**

*My job re-reads the whole Activity Feed every time. What should I save between runs?*

Save a cursor, which is an opaque string marking your position in the feed. Call `GET /v1/compliance/activities` on the Claude Compliance API and keep paging until `has_more` is `false`. Persist the `first_id` from that final response. On the next run, send it unchanged as `before_id`, and you receive activities newer than the saved position.

A backfill walks the other way, so it uses the other pair: persist `last_id` and send it as `after_id`. In short, `first_id` feeds `before_id` for newer activities, and `last_id` feeds `after_id` for the opposite direction. Never parse or edit either value.